`TaskList` and `TaskGet` are the two read tools among the four Task tools in a Claude Agent SDK session. Claude calls `TaskList` to read its todo list back and `TaskGet` to fetch one task's full details. In Claude Code v2.1.268 and later, both are provided by default only on Claude Opus 4.7, Claude Sonnet 4.6, Claude Haiku 4.5 and earlier models, and other models need an opt-in. Setting `CLAUDE_CODE_ENABLE_TASKS=0` provides `TodoWrite` in place of the Task tools.